**An earnings recap rather than a press release summary**

To keep earnings bullets from reading like a summary of a press release, commentary is credited to company leadership instead of being stated as plain fact. A bullet might begin "CFO noted…" or "Management highlighted…". This convention governs the Recent Earnings Highlights of the equity research tear sheet produced by the tear-sheet skill in the partner-built S&P Global plugin.